The workflow buttons below the chat input in Claude's interface are examples of prompts, the user-controlled primitive of an MCP (Model Context Protocol) server. Every such button stands for a predefined, optimized workflow. A single click from the user is enough to start it, which reflects the rule that users decide when prompts run.